**Small startup here. We have PostHog, and one of us wants to try Pydantic Logfire. Will either accept traces of our Claude calls?**

Each of them will. PostHog and Pydantic Logfire are both Anthropic partner platforms that can receive OpenTelemetry traces from the Claude API and the Anthropic SDK. PostHog is an all-in-one platform for building products, and Pydantic Logfire provides production-grade AI and general observability.

OpenTelemetry is the vendor-neutral standard behind this feature, and a trace is the record of one request through your system. Once traces arrive in PostHog or Logfire, you can use them to debug failed or slow requests and to track token spend and latency. SDK tracing needs no permission, whereas API tracing needs the Admin permission and covers any client.